Ten minutes after an office manager at a landscaping business asked the Claude Console to drop an old Amazon S3 bucket, its row is still on the page. She pings the developer to ask whether the click registered.

She was deleting an Enterprise Frontier Safeguards (EFS, beta) storage destination on Claude Platform, an action that can't be undone. It begins on the Data retention page, under **Storage destinations**, with **Delete** in the row's menu. A refused delete comes with a message that states the reason.

For a row that is still listed after a few minutes, the next move is **Finish deleting** in that same menu. Should it remain after an hour, the Anthropic account team is the contact. Anthropic's access to the bucket is removed only once the row has disappeared, and the bucket itself can be deleted after that.